On Monday the sales team at a furniture wholesaler noticed that their Claude plugin behaved differently. Tomás, the administrator, asked around, and nobody remembered switching anything.

The Compliance API activity feed records each update to a plugin's served version, the version that members are served, under this type:

```
GET /v1/compliance/activities?activity_types[]=claude_plugin_served_version_updated
```

An activity appears when an administrator or the owner chose a version, when a saved or synchronized version became the served version, or when an accepted library submission was published into the plugin. The `trigger` field gives the cause as `library_publish`, `manual`, `marketplace_sync`, `save` or `unspecified`, and `plugin_id` identifies the plugin.

One exception matters to Tomás. A version that became the served one as soon as it was created may have no such record, so he also checks `became_served_version` on `claude_plugin_version_created` activities.